A graduate student running an agent on a lab workstation notices that its container vanishes about a minute after the agent finishes answering. She suspects a crash.

This is the expected behavior of the self-hosted sandbox in the MongoDB Atlas cookbook for Claude Managed Agents (anthropics/claude-cookbooks). It uses the SDK's default idle policy. Each per-session container exits 60 seconds after the event `session.status_idle` arrives with `stop_reason: end_turn`. Any other event resets the clock.

Once the container exits, Docker removes it because it was started with `--rm`. The per-session volume that backs the agent's `/workspace` working tree is not removed. It persists for the next message in that session, so the student can send another message later and the files will still be there.